**Keeping an unconfigured plugin's hook fast and error-free**

In a project where a Claude Code plugin has not been configured, its `.claude/plugin-name.local.md` file is absent. To avoid errors in that case and to keep the hook fast, the hook can test for the file first and return immediately:

```bash
if [[ ! -f "$STATE_FILE" ]]; then
  exit 0  # Not active
fi
```

Here `STATE_FILE` holds the path of the settings file. Among the best practices drawn from real plugins in the plugin-dev plugin-settings reference, this technique is listed first and is called the quick exit pattern.